Claude Whiteboards, in the beta that Anthropic announced on November 10, 2026, is available on all paid Claude plans. It works on three platforms: web, desktop, and mobile. Availability on a plan does not always mean it is switched on, because Enterprise plans have it off until an admin enables it, while Team plans have it on by default.